**Omitting `audience` from a Kubernetes federation rule**

The `audience` matcher in a Workload Identity Federation rule restricts Claude API token exchanges to Kubernetes tokens issued for a given audience, such as `https://api.anthropic.com`. A rule that omits it also matches the cluster's default-audience tokens, which every pod already has projected. The `match` block below has no `audience` and therefore accepts default-audience tokens whose subject fits.

```json
{
  "match": {
    "subject_prefix": "system:serviceaccount:inference:inference-worker"
  }
}
```